# Worked example: a routing and an actual in different time units

The consolidated dataset contract of the claude-for-manufacturing plugin illustrates its `routings` and `operation_actuals` tabs with part PN-4471-B. Long rows wrap.

```
# routings
site,source_system,source_ref,as_of,join_status,mismatch_class,
part_number,part_number_verbatim,part_revision,op_seq,work_center,
work_center_verbatim,cell,setup_hours,run_time_per_unit,run_time_unit,
time_unit_flag,routing_mismatch

Fairview,manual,erp_routings.csv:3,2025-11-12T00:00:00-05:00,matched,4,
PN-4471-B,PN-4471-B,1,20,HAAS-VF4-02,HAAS-VF4-02,CELL-B,1.25,7.00,min,
"routing in min, actuals in h - not converted",revision_mismatch

# operation_actuals
site,source_system,source_ref,as_of,join_status,mismatch_class,
production_wo,production_wo_verbatim,part_number,part_number_verbatim,
op_seq,work_center,work_center_verbatim,cell,actual_setup_hours,
actual_run_hours,qty_completed,uom,closed_date,time_unit_flag,
actuals_confidence,confidence_reason

Fairview,manual,erp_operation_actuals.csv:2,2026-03-18T00:00:00-04:00,matched,,
WO-87412,WO-87412,PN-4471-B,PN-4471-B,20,HAAS-VF4-02,HAAS-VF4-02,CELL-B,
1.30,23.33,200,each,2026-03-18,"routing in min, actuals in h - not converted",
probable_standard,"0.1167 h/pc here vs 0.1173 h/pc on WO-87655 (0.6% apart); 7.00 min routing standard = 0.1167 h/pc (0.0% apart)"
```

**Revision.** The routing belongs to revision 1. Quoted against revision 2, it carries `revision_mismatch`, so it is no basis for that quote. It may be shown as superseded and is never priced from.

**Time units.** Both rows name the two units in `time_unit_flag`, and neither value is rewritten. While that flag is set, or when `run_time_unit` is `undeclared`, a consuming skill reports the value in its original unit and keeps it out of comparisons and hours figures until the plant says what the unit is.

**Quantity units.** Rule 5 applies the same caution to quantities: differing units of measure are flagged, never silently summed. In version 6 of the contract, `uom` is required with any `qty` and never inferred, and `currency`, an ISO 4217 code, is required with any `amount` such as a standard cost, PO cost or sales price.

**Confidence.** WO-87412 ran at 0.1167 h/pc, which is 0.6% from WO-87655 and 0.0% from the routing standard. Both tests fired, so `actuals_confidence` is `probable_standard`. The row stays on the tab and is shown, but it never outranks a geometry-derived estimate.

**Setup.** Here `actual_setup_hours` is 1.30. A null in that column would mean the setup and run split is unknown, and it would never be re-amortized as if known.